**Migration memo: moving a form reader to a high-resolution-tier Claude model**

Our form reader hard-codes sizes that belong to the standard resolution tier. Claude models fall into two tiers with different image limits, so these items need attention before the switch.

*Limits.* The edge limit, the longest either side may be, rises from 1,568 px to 2,576 px. It determines the final size only for elongated images, such as a panorama or a tall phone screenshot. The visual token budget rises from 1,568 to 4,784. An image costs `⌈width / 28⌉ × ⌈height / 28⌉` tokens, and this budget is what sets the size for nearly all photos and screenshots.

*Coordinate space.* The same file can yield different coordinates on each tier. Our 1075×1520 scans cost 2,145 tokens. The standard tier shrinks them to 924×1307, and our code scales the returned boxes back up. The high-resolution tier leaves them unchanged, so coordinates already match the original. Keeping the old scale-up would push boxes off their fields.

*Padding.* This behavior continues. Every image is padded on the bottom and right to a multiple of 28 px, whether or not it was resized. The familiar 924×1307 to 924×1316 step is one instance. Padding carries no content, so normalization must use the un-padded size, which for these scans will now be 1075×1520. Padded dimensions would scale each coordinate slightly.

*Crops.* We send crops for small fields because downscaling costs small elements precision. A high-resolution-tier model is the alternative answer to that problem. Wherever we keep cropping, the returned coordinates are relative to the crop and still need the crop origin added to land on the full page.